**Q: When did Claude's Compliance API start covering Cowork and Claude Code, and who got it first?**

Anthropic announced the extension on August 11, 2026. At that point the coverage was in beta for Claude Enterprise customers. The Compliance API is the interface that security and compliance teams use to pull records of how Claude is used in their organization, and it already served Claude chats. The announcement added Claude Cowork on three surfaces, which were the desktop app, the web, and mobile, and Claude Code on two, the CLI and the desktop app. The beta label did not last long: an update from Anthropic dated August 26, 2026 said that this Cowork and Claude Code coverage had become generally available.